Where should a GitHub repository put its skills so that a Claude Managed Agents session finds them? The session, which is a single run of a previously created agent, looks for repository skills as it starts up, and it looks at the top level of the repository. The directory to use is therefore `.claude/skills`, placed at the repository root. Skills kept there are discovered at session start.